An agent on Claude Managed Agents that is permitted only one or two hosts gets search results from those hosts alone, because results from every other host are dropped. Shrink the permitted set to zero and the web goes dark for it: searching yields no result and fetching yields no page. Both effects come from an environment whose network policy is `limited` (deny-by-default). The setting that decides them is `allowed_hosts`, which governs `web_search` and `web_fetch` under that policy.